The alerting rule at a furniture retailer is simple: page someone if the Access Transparency check exits with a nonzero code. One category of event slips past that rule.

`axt-verify`, Anthropic's verifier for the Access Transparency transparency log (beta), labels an event "not logged" when the Activity Feed serves it without `transparency_log_leaf_index`, the field giving the event's position in the log. The tool reports such events and does not fail the run on them.

A missing index has two expected explanations. Either the organization was not enrolled in Access Transparency when the event was served, or the event was recorded before the organization's log was created. An index-less event dated after the log's creation and inside an enrolled period is not expected. To notice one, the retailer reviews the not-logged list in the run's summary or in the `--json` output instead of relying on the exit status alone.